Invoice processing, nightly report generation, batch translation and one-off analysis share a shape: take input, produce output, stop. As long as every invocation stands alone, a Claude Agent SDK agent doing such work needs no server and no stored sessions. Treat the container like a CLI and trigger it from cron, a CI step or a queue worker. In the Claude Cookbook recipe "Hosting your agent", which deploys a Python research agent, this one-prompt-per-container approach is Tier 1a, ephemeral hosting.